A city library's web editor knows that the top menu breaks on smaller screens and must now choose a repair. Hiding everything behind an icon is one option, but he isn't sure it is the right one.

Anthropic's article "Build responsive web layouts" says that when Claude is asked to analyze a navigation structure, it can suggest approaches like these:

- converting to a hamburger menu at a breakpoint (a viewport width where styles change)
- adjusting padding and font sizes to prevent wrapping
- restructuring the navigation hierarchy to reduce horizontal space requirements

No single fix applies everywhere. According to the article, the solution depends on the cause: the navigation may have too many items, items that are too wide, or container constraints that don't flex properly. The editor should work out which of the three describes the library's menu before choosing.